On a Claude Tag channel page in claude.ai, **How Claude participates** has four named modes, each with an API counterpart. **Always awake** maps to `always_awake`, **Respond automatically** to `automatic`, **Start a thread session for every top-level message** to `thread`, and **Only when @-mentioned** to `mention_only`. Through the beta Claude Tag API, which only Claude Enterprise organizations can use, the chosen identifier goes in the `type` field of an object, such as `{"type": "automatic"}`, and that object is the value of `reply_mode`.